**I'm new to this. My agent was set up to delegate to other agents, and I'd like to wipe that whole configuration. How do I remove it?**

Update the agent and set `multiagent` to null. In Claude Managed Agents (beta), `multiagent` is the block that lets an agent hand work to other agents, and sending `"multiagent": null` in the update request clears all of it. With the Python SDK:

```python
agent = client.beta.agents.update(
    agent.id,
    multiagent=None,
)
```

Each SDK spells null its own way: `multiagent: null` in TypeScript, `multiagent: nil` in Ruby, `.multiagent(Optional.empty())` in Java, `Multiagent = null` in C#, and `.multiagent(Nullable::Null)` in Rust. Leaving the field out of the request does not clear it, because omitted fields are preserved on update.